If a whole department should work from an identical, already configured Claude plugin, the person to involve is the organization's admin. Assigning the plugin to a single group is possible on Enterprise plans, and it delivers one shared version to each member of that department. Apart from group assignment, an admin is able to add the customized plugin for the organization.